Two months before requests to one Haiku model began failing on the Claude API, Anthropic gave notice. The deprecation was announced on December 19, 2025, and retirement followed on February 19, 2026, with Amazon Bedrock and Google Cloud still offering the model at that point and Claude Haiku 4.5 named as the upgrade. The deprecated model was Claude Haiku 3.5.